**Q: We feed scanner output into our own tooling. My understanding is that the Claude Security plugin for Claude Code gives each finding an ID meant to persist between scans. Correct?**

A: Yes. The ID is `claudeSecurityPluginFindingId`, and it is designed to stay the same from scan to scan so that tooling can tell a known finding from a new one. Both machine-readable outputs carry it. `CLAUDE-SECURITY-RESULTS.jsonl` holds the findings as one JSON object per line. `CLAUDE-SECURITY-RESULTS.sarif` holds the same findings as a SARIF 2.1.0 log, intended for GitHub code scanning, IDE SARIF viewers and other tooling that speaks the SARIF standard.